The maintenance file failed to arrive overnight at a bottling plant. Priya, the plant controller, fears that the morning report will either be missing or will show zero downtime and make the night look perfect.

The morning-plant-pulse skill in the Claude for Manufacturing plugin addresses both fears. When an export did not land, it tells Claude to still run. The day record, the stored entry for that production day, is marked:

```
data_complete: false
```

The gap is shown at the top of the page and as a gap in the trend, never as a zero. The skill also asks no questions, so it does not wait for someone to explain the missing file. Its stated reason is short: "There is nobody there at 4am." Priya gets a report that states what is missing.